**Q: Once I've listed tunnels with the Anthropic Terraform provider, which fields do I get for each one?**

Each entry in the `items` list of the `anthropic_beta_tunnels` data source carries five attributes. All five are read-only, and all five are of type String:

- `id`: the tunnel's unique identifier.
- `display_name`: its human-readable name.
- `domain`: its Anthropic-assigned hostname.
- `created_at`: when it was created.
- `archived_at`: when it was archived.

Two of them can be null: `display_name` if it is unset, and `archived_at` if the tunnel is not archived. The provider (`anthropics/anthropic`) is in public beta, so breaking changes that require configuration updates are possible.

```hcl
data "anthropic_beta_tunnels" "example" {}

output "tunnel_ids" {
  value = data.anthropic_beta_tunnels.example.items[*].id
}
```